# Post-mortem exercise: a Claude Fable 5.1 caching forecast that ran too high

**Scenario.** In this hypothetical case, a shopping assistant on the Claude API attaches a 200,000-token product catalog to every request. The team uses prompt caching, which lets the API read repeated content such as a large system prompt, document or conversation history from cache instead of reprocessing it, cutting both cost and latency. The busiest hour has one cache write and 500 cache reads on Claude Fable 5.1, whose base input price is $10 per million tokens.

**Forecast against actual, catalog tokens only.**

| Item | Forecast | Actual |
| --- | --- | --- |
| One 1-hour write, 0.2M tokens at $20 | $4 | $4 |
| 500 reads, 100M tokens | $100 | $25 |

**What was right.** Storing content is billed as a write. A cache valid for 1 hour costs 2x base input and saves money after two reads. The alternative, valid for 5 minutes, costs 1.25x and saves money after one read.

**Root cause.** The spreadsheet kept the 0.1x read multiplier from Claude Fable 5. Read multipliers vary by model between 0.025x and 0.1x. Fable 5.1 and Mythos 5.1 sit at the bottom, 0.025x, or $0.25 per million tokens. Fable 5.2 and Mythos 5.2 also use 0.025x, which comes to $0.20.

**Corrections.**

1. Store the read multiplier per model instead of as one constant.
2. Multiply modifiers together. Caching multipliers stack with the Batch API discount and with data residency pricing, so US-only inference at 1.1x would turn this $29 into $31.90.
3. For models run in fast mode, the premium high-speed option, apply the caching and data residency multipliers on top of the fast mode price.